**Comparing the tool groups in Jaz Accounting**

The Claude marketplace page for the Jaz Accounting plugin names 24 tools. Sorted by the kind of record in each name, they fall into five groups of uneven size.

| Group | Count | Tools |
|---|---|---|
| Organization and context | 2 | `get_organization`, `get_my_context` |
| Accounts | 5 | `list_accounts`, `search_accounts`, `create_account`, `update_account`, `bulk_upsert_chart_of_accounts` |
| Contacts | 6 | `list_contacts`, `search_contacts`, `get_contact`, `get_contact_signals`, `create_contact`, `update_contact` |
| Invoices | 10 | `list_invoices`, `search_invoices`, `get_invoice`, `create_invoice`, `update_invoice`, `delete_invoice`, `pay_invoice`, `finalize_invoice`, `apply_credits_to_invoice`, `download_invoice_pdf` |
| Bills | 1 | `list_bills` |

Accounts, contacts and invoices share four verbs in their tool names: list, search, create and update. Contacts and invoices also have a get tool, `get_contact` and `get_invoice` respectively.

Each of these three groups has something the others lack among the named tools. The accounts group holds the only bulk tool, `bulk_upsert_chart_of_accounts`. A chart of accounts is the list of accounts a business uses in its books, and "upsert" is the usual term for inserting a record or updating it if it already exists. The contacts group has `get_contact_signals`. Invoices form the largest group, adding tools whose names refer to deleting, paying, finalizing, applying credits and downloading a PDF.

Bills appear once among the 24 names, through `list_bills`. The named tools are a small share of the plugin's total, which its listing puts at 358 operations.